**Reading an error that names the environment key**

The environment key appears in the error that a worker prints when it exits without running tool calls in a per-session Claude Managed Agents sandbox (self-hosted, beta), yet the key is not what to supply. The error means either that the worker found no usable work item secret and no key, or that it is too old to run on the secret alone. Adding the key would put access to every session in the environment inside one sandbox. Check the worker's version and confirm that the secret reaches the sandbox.